**What a developer may change on a Claude button**

Claude Platform OAuth, a Beta Service whose behavior can change during the beta, provides two buttons for applications: a sign-in button (for example, "Sign in with Claude") and a Linked billing button ("Link your Claude organization"). They share one design, and only two aspects of that design are open to you: how large the button is, and whether it is the light or the dark version. The font, the colors, and the proportion between the logo and the words stay as Anthropic specifies them.

Each of the two choices has one mechanism in HTML and CSS. For the dark version, add the class `claude-button-dark` next to `claude-button`, as in `class="claude-button claude-button-dark"`. The dark class works by redefining four CSS variables:

```css
.claude-button-dark {
  --claude-button-fill: #141413;
  --claude-button-fill-hover: #262624;
  --claude-button-text: #FAF9F5;
  --claude-button-border: #73726C;
}
```

For size, edit the standalone `font-size` declaration in the `.claude-button` rule, which defaults to `0.875rem`. The `font` shorthand directly above it also contains a size, and that one must be left alone. A single edit is enough because the scalable dimensions are expressed as `calc(Nem / 14)`, with N being the dimension in pixels when the text is 14 pixels. The gap between logo and words, for instance, is `calc(10em / 14)`.

Two things do not grow or shrink with the text: the 1-pixel border and the focus outline. Every other size follows the button's font size.